`svac_...` is the ID form of the Anthropic-managed service account to which Claude's Usage and Cost Analytics API (beta) attributes token usage from some Claude Managed Agents sessions. For that usage, the account is the `actor`, meaning the identity credited with the request, and `api_key_id` is `null`. Looking for the account among the service accounts your organization created won't find it, because it isn't listed there.